**What self-hosting changes and what it leaves alone**

Choosing self-hosted sandboxes for Claude Managed Agents moves tool execution onto your infrastructure. Sorting the effects into two lists makes the choice easier to reason about.

**Unchanged**

- Anthropic keeps securing the parts it runs. Session and work queue integrity, multitenant isolation, and agent-context minimization are covered in every environment.
- Sessions remain stateful resources. Their transcripts persist until you delete them.

**Changed**

- Securing the sandbox image, runtime, network, credentials and the data in your environment becomes your duty.
- Network reach is whatever your VPC and firewall rules allow. Suppose an agent's tools need one package registry and one internal service. Outbound traffic should be limited to those endpoints, because a compromised tool execution facing no egress restrictions can reach arbitrary external hosts.
- Zero Data Retention (ZDR) has one narrow opening. Managed Agents is not eligible for ZDR, except for self-hosted Managed Agents under Legacy ZDR. Self-hosting outside Legacy ZDR does not make the feature eligible.

**Dependent on the platform**

Self-hosted sandboxes are in beta, under the header `managed-agents-2026-04-01`, on these platforms:

| Platform | Status | Note |
|---|---|---|
| Claude API | Beta | |
| Claude Platform on AWS | Beta | |
| Claude Models on Google Cloud (Anthropic managed) | Beta | You write your own worker, which calls the Environments Work endpoints |

The worker is the process that claims work items and runs tool calls. On every cloud platform, run those calls where they cannot reach the worker's cloud credentials or the cloud metadata server.